# Worked example: first Claude Code managed settings on a Windows device

An administrator who runs Claude Desktop on third-party (3P) follows a guide that asks for an `HTTPS_PROXY` environment variable in Claude Code managed settings, the administrator policy for Claude Code. The target is a Windows device whose user also runs sessions in Windows Subsystem for Linux (WSL).

She starts by checking the two Windows locations: the file `C:\Program Files\ClaudeCode\managed-settings.json` and the `Settings` registry value under `HKLM\SOFTWARE\Policies\ClaudeCode`. Neither exists, and there is no `managed-settings.d` folder, so these will be the machine's first managed settings. She uses the starting example for first settings:

```json
{
  "parentSettingsBehavior": "merge",
  "env": {
    "HTTPS_PROXY": "http://proxy.example.com:8080"
  }
}
```

For a different environment variable she would replace the `HTTPS_PROXY` line, and for a key she would replace the whole `env` block.

Two Windows side effects need attention before she deploys.

The first concerns WSL. Creating `managed-settings.json` on this device blocks the user's WSL sessions until she allows them. She does that by setting `disableWslSessions` to `false` in machine policy (`HKLM`). That is an app-behavior key of Claude Desktop, not part of the Claude Code file above. She also notes a limit: by default the Windows file doesn't apply inside WSL, so the proxy variable won't reach the WSL sessions that she allows.

The second concerns an older policy. Her team deploys a per-user policy under `HKCU\SOFTWARE\Policies\ClaudeCode`, and the new settings take the place of it. She reads through the `HKCU` policy and copies every key that the team still needs into the new file.